Oluwaseun maintains a build agent whose pre-action check calls a slow linting service. On busy afternoons the service takes longer than usual, and the verdict his check computes never seems to reach the agent.

His check is a hook callback in the Claude Agent SDK, meaning code that runs in response to an agent event. Claude Code runs every such callback under a timeout. Once a callback exceeds it, Claude Code cancels the callback and discards its output, so a late answer counts for nothing.

The limit is configurable. Each callback is registered through a `HookMatcher`, the object that pairs an optional matcher pattern with a list of hooks, and its `timeout` field sets the limit in seconds. Oluwaseun raises `timeout` on the `HookMatcher` that holds his linting check. Leaving the field unset means the event's own default applies.